**Keeping chunk summaries and the merged summary on the same topics**

When a sublease agreement is summarized in pieces, each partial request to Claude and the final combining request should target identical points. Anthropic's Python meta-summarization example arranges this with one shared list instead of two. Every per-chunk call to `summarize_document()` receives it as an argument, and the closing prompt repeats it as newline-separated text. Editing that single list therefore changes the focus of both stages. Its name is `details_to_extract`, and this shortened excerpt shows where it lands in the closing prompt:

```python
details_to_extract_str = "\n".join(details_to_extract)

final_summary_prompt = f"""
Focus on these key aspects:
{details_to_extract_str}
"""
```